# Comparison: Why Advolve Selected Claude and What It Uses Claude For

Anthropic's case study on Advolve, a digital marketing automation company, gives two five-item lists about Claude, with no model version named. One covers the qualities behind the selection and the other covers the work that Claude's reasoning supports. The lists are independent, so the rows below are not matched pairs.

| Qualities behind the decision | Work supported by Claude's reasoning |
|---|---|
| Advanced code generation for complex technical implementations | End-to-end workflow automation across advertising platforms |
| Consistent reliability with lower hallucination rates | Real-time data validation and process integrity checks |
| Superior performance in technical validation tasks | Dynamic budget allocation and optimization |
| Comprehensive documentation and implementation support | Multi-platform content generation and deployment |
| Sophisticated multi-platform workflow orchestration | Complex decision-making for campaign management |

Two themes appear on both sides. Validation is a selection criterion and also a daily task, and work across multiple platforms is likewise present in each column.

The cross-platform theme matches how the product grew. Co-founder João Sobreira said that after starting with creative assets, Advolve went on to automate the entire configuration, deployment and optimization of campaigns across platforms. In that expanded system, machine learning allocates budgets dynamically among platforms and adapts content to get the best return on ad spend.

For clients, the case study reports a change in staffing. Operations that once needed large teams ran efficiently with lean staffs on Advolve's platform, with human-level performance maintained.